Clean text, free of page numbers and surplus whitespace, is what Anthropic's Python example produces before asking Claude to summarize a legal PDF. Two regular expressions do the cleaning once `pypdf.PdfReader` has supplied the page contents:

```python
text = re.sub(r"\n\s*\d+\s*\n", "\n", text)
text = re.sub(r"\s+", " ", text)
```

The PDF is fetched over the network and kept in memory:

```python
url = url.replace(" ", "%20")
response = requests.get(url)
pdf_file = BytesIO(response.content)
```

Both the extraction and the cleanup live in the function that receives `pdf_file`, which is named `get_llm_text()`.